**With the district version of Claude for Teachers, who holds the terms and the privacy agreement?**

The school or district holds them. For Claude for Teachers for schools and districts, Anthropic provides school- and district-level K-12 Terms and a Data Processing Agreement. The result, as Anthropic describes it, is that one set of FERPA-aligned commitments applies across the entire organization. An administrator accepts the K-12 terms and student data privacy agreement as part of setting up the school or district.